Kwame's C# console app for a community garden prints the names of the planting-calendar tools at startup, yet his requests to Claude contain only the question text. He never passed the tools along.

In a C# Model Context Protocol (MCP) client, which connects Claude to the tools on an MCP server, listing tools and passing them to the model are separate steps. The second step uses `ChatOptions` from Microsoft.Extensions.AI:

```csharp
var tools = await mcpClient.ListToolsAsync();

var options = new ChatOptions
{
    MaxOutputTokens = 10000,
    Tools = [.. tools]
};
```

`mcpClient` is the client returned by `McpClient.CreateAsync()`. The result of `ListToolsAsync()` goes into `Tools`, and the tutorial (.NET 10.0 or higher, model `claude-haiku-5-5`) sets `MaxOutputTokens` to 10000. Kwame then includes the options with every query by calling `anthropicClient.GetStreamingResponseAsync(query, options)`, where `anthropicClient` is his `IChatClient` built with `.UseFunctionInvocation()`.